**Q: How can I keep someone from signing in to a different org in Claude Desktop and picking up that org's settings? And will the fix break what users set up on their own?**

Deploy a machine-scoped Claude Desktop profile. In it, set `forceLoginOrgUUID` to your Claude organization's ID, so that users can't move the device to another organization's admin console configuration by signing in. Put your inference provider keys or bootstrap keys in the same profile, or configure your inference provider in the admin console. As for users' own setups, yes, they stop applying: with this profile the app no longer reads the configuration that users applied, including its inference provider and its other settings.